**Detecting a problem and reporting it from an MCP tool**

For every way a tool can fail, its code has two jobs: notice the problem, then halt and explain it to Claude. In version 2 of the MCP (Model Context Protocol) Python SDK, a check such as an `if` statement handles the noticing. Here, a room booking tool treats a 404 status from the booking API as a sign that no room has the given ID:

```python
if response.status_code == 404:  # no room has this ID
    raise ToolError(
        f"No room has the ID {room_id}. "
        "Call find_available_rooms to look up the room's ID."
    )
```

The second job falls to `raise ToolError(...)`, which ends the function and delivers the message in its parentheses to Claude.